When a teacher's way of working with AI no longer seems like following a framework and simply feels like how they work, the competencies behind it have become invisible through good use. Claude Academy's AI Fluency for K-12 Educators course describes this outcome for its 4Ds: Delegation, Description, Discernment, and Diligence. Everyday educator work is where the course says the complete 4D workflow can be put to use.